**Three providers for running Claude Code in GitHub workflows**

The Anthropic API, AWS Bedrock and Google Vertex AI can each serve as the provider when Claude Code runs inside a GitHub workflow through the base action of the anthropics/claude-code-action repository. Supporting all three is what the project's CLAUDE.md calls a "provider-agnostic design." A workflow selects Bedrock with `use_bedrock: true` or Vertex AI with `use_vertex: true`, and the Anthropic API is used by default.